**Why a migration needs tests on the public surface**

A language migration needs a judge: checks that run against the old code and the new code alike, through the public surface. Without one, Anthropic's Claude Code Migration Kit holds that the migration has no exit condition. Existing tests are therefore sorted into two groups and counted, with three examples apiece. Those exercising the public surface carry over, and those importing internals are lost along with the old language. This count acts as a gate under the question "Do the tests survive?" in `prompts/00-feasibility.md`.